**How did the Twilio PM who built the Feature Factory decide what Claude was allowed to do on its own?**

Michael Carpenter, Director of Product at Twilio, sorted operations into a four-tier risk model for the Feature Factory, the self-learning development system he built with Claude Code. Tier one is fully autonomous and covers read-only queries such as logs and status checks. Tier two is controlled with guardrails, and sending a rate-limited test SMS is his example. Human approval is required for tier three, which includes deploying code, configuring webhooks and purchasing numbers. Tier four holds what is never autonomous: deleting resources, force-pushing and skipping hooks. The model grew out of a boundary he set earlier: "CLI is for humans. MCP is for agents."